**Where is the control that gives a published plugin to all members?**

*Okay, so our bioinformatician published her plugin, I approved it, and now I'm clicking around the admin settings looking for the "give it to everyone" button. We're on Claude Team and I'm an Owner. Help?*

The control you want is called **Default access**. Open **Organization settings > Plugins** and locate the published copy of her plugin, which is the row not marked **Member**. At the end of that row there is a menu. Open it and select **Default access**. From there, choose **Added by default** if members may turn the plugin off, or **Required** if it should stay on. Owners on Enterprise plans follow the same path, and it applies to published skills too.